A film-production startup is prototyping a tool that turns scripts into shooting schedules. The first test results are mediocre, and the developer's instinct is to swap models right away.

The suggested order on Claude Platform has a step in between. Claude Opus 5.6 (`claude-opus-5-6`) is the starting point for most workloads. Its effort parameter, which steers how much the model thinks, defaults to `medium` on the Claude API, so the first move is to set a higher effort explicitly and rerun the evals. If Opus 5.6 at higher effort still falls short, the next choice is Claude Fable 5.2 (`claude-fable-5-2`). Fable 5.2 is also the direct pick when the work involves demanding reasoning or long-horizon agentic tasks.

One check applies to both models: an organization that uses zero data retention should review the data retention requirements before choosing Claude Opus 5.6 or Claude Fable 5.2.